# Decision guide: keeping, deleting and tracking Claude Desktop history in Claude for Government

Administrators of Claude for Government have fewer central controls over Claude Desktop history than the key names of other deployments suggest. Match the goal to what is available.

**Delete idle conversations on a schedule.** This is not available. The Config page offers no such setting, and session retention keys from other Claude Desktop deployments, `chatSessionRetentionDays` among them, do not apply; omit them from the configuration profile. The available path is for users to delete inactive chats and Cowork tasks in bulk.

**Stop users from deleting history.** This is not available either. The admin portal has no legal hold, and no setting blocks users from removing their own conversations.

**Keep a copy of a user's history.** Back up the user's data from the device.

**Let users carry their data to another computer themselves.** Turn on **Export and import between computers**, which starts off. Before doing so, weigh three properties of the export. It is an unencrypted zip file of the computer account's Claude Desktop data. Any user in the same tenant who has the setting on can import it. The Claude for Government service never handles the file and records neither exports nor imports.

**Know when those transfers happen.** Set a **Telemetry endpoint** pointing to your own OpenTelemetry collector, and keep **Application event level (Claude Desktop)** at a value other than **Off**, since **Off** produces no such records. The collector then gets one `custom3p_device_transfer_completed` log record per saved export or finished import, naming the user, the direction and the session count.